A quick summary of a candidate's profile, application and activity history is one of three kinds of information a recruiter can request in Claude from Teamtailor data. The other two are answers about open jobs and a view of how candidates progress through each recruitment pipeline stage. All three come from the Teamtailor plugin in the Claude marketplace.